**Q: Rivet standup bot in Zoom Team Chat: what happens, in order, after someone types the slash command?**

The rivet-sdk skill in the partner-built Zoom plugin from anthropics/knowledge-work-plugins gives a three-step flow for its Team Chat standup bot scenario:

1. The slash command enters the chatbot webhook.
2. The bot queries channel and member lists through Team Chat endpoints.
3. The bot posts or updates interactive message cards.

The entry point is therefore the webhook, the lookup of channels and members comes in the middle, and the visible output is a message card that can be either new or updated. The scenario uses two Rivet modules for this, `ChatbotClient` and `TeamChatClient`.